**Q: Our product resells Claude access to end users. I assumed Access Transparency was just something any customer asks their rep for. True for us too?**

Platform deployments are an exception. Access Transparency, Anthropic's audit record of human access to your data by its personnel, is not available on request for a platform that serves Claude to its own end users. There is another route: attaching a customer-managed encryption key (CMEK) can turn it on. If you offer Enterprise Frontier Safeguards to your customers, follow the guidance on when and where Access Transparency turns on instead. Your Anthropic account representative is still the right contact for discussing your use case.